Whichever error class a Claude SDK uses for a failed API response, four values are exposed on it under the SDKs' shared rules. Three come directly from the error body: `error.type`, `error.message` and `error.details`. The fourth identifies the specific failure, and it is found at `error.details.error_code`. Contributors find this requirement in the CLAUDE.md file of the anthropic-sdk-typescript repository on GitHub.